A scheduled agent run that comes due but never opens a session can trigger an alert on self-hosted Claude Managed Agents. The setup has two steps in order: route the server's metrics to Prometheus, then load an alert rule shipped in the release's archive at `monitoring/prometheus-alerts.yaml`. The affected scheduled deployment is found afterward through `deployment_id` in the server's log. The rule to load is named `CMAScheduledRunsMissed`.